# Choosing the URL and Credentials for a User Profile Update

Update User Profile edits a user profile, the record of an entity that a platform serves through the Claude API. The path always ends in `/v1/user_profiles/` followed by the ID of the profile to update, a string shaped like `uprof_...`. The host and authentication depend on where you reach Claude. All three calls below set `account_status` to `suspended` and send `anthropic-version: 2026-10-21`.

**With an Anthropic API key**, call `api.anthropic.com` and pass the key as a bearer token:

```bash
curl https://api.anthropic.com/v1/user_profiles/$USER_PROFILE_ID \
    -H 'Content-Type: application/json' \
    -H 'anthropic-version: 2026-10-21' \
    -H "Authorization: Bearer $ANTHROPIC_API_KEY" \
    -d '{"external_user_details": {"account_status": "suspended"}}'
```

**On Claude Platform on AWS**, the host contains the region. The request is signed through curl's `--aws-sigv4` option with AWS credentials, and it adds a session token and a workspace ID:

```bash
curl https://aws-external-anthropic.$AWS_REGION.api.aws/v1/user_profiles/$USER_PROFILE_ID \
    -H 'Content-Type: application/json' \
    -H 'anthropic-version: 2026-10-21' \
    --aws-sigv4 "aws:amz:$AWS_REGION:aws-external-anthropic" \
    --user "$AWS_ACCESS_KEY_ID:$AWS_SECRET_ACCESS_KEY" \
    -H "x-amz-security-token: $AWS_SESSION_TOKEN" \
    -H "anthropic-workspace-id: $ANTHROPIC_AWS_WORKSPACE_ID" \
    -d '{"external_user_details": {"account_status": "suspended"}}'
```

**On Google Cloud (Anthropic managed)**, the project is part of the URL, and the bearer token comes from `gcloud`:

```bash
curl https://claude.googleapis.com/v1/projects/$ANTHROPIC_GOOGLE_CLOUD_PROJECT/locations/global/claudeOrganization/invoke/v1/user_profiles/$USER_PROFILE_ID \
    -H 'Content-Type: application/json' \
    -H 'anthropic-version: 2026-10-21' \
    -H "Authorization: Bearer $(gcloud auth application-default print-access-token)" \
    -d '{"external_user_details": {"account_status": "suspended"}}'
```

The credentials that you hold point to the right call. An Anthropic API key goes with the first form, an AWS access key, secret key and session token go with the second, and Google application-default credentials go with the third. The JSON body is identical across the three, so moving between platforms changes the URL and the authentication lines.